**If I build a new vertical on commerce-agents, should my industry-specific logic go into the core packages?**

No. The design rules in the CLAUDE.md of anthropics/commerce-agents keep the core domain-neutral. A vertical, meaning one of the examples under `examples/<vertical>/`, adds its UI through `PresentationExtension` and keeps everything else that is specific to it within itself. A companion rule governs the shared machinery: each mechanism is defined once, either in `commerce_common` (what the shopping and merchant roles share) or in a role's core. That single definition is shared by all three paths, which are the Messages API, the Claude Agent SDK and Managed Agents.